**Is telling Claude not to merge enough?**

An engineering manager, Ingrid, has her team end every Slack request with a line reserving the merge for a human. She considers the matter settled. With Claude Tag, which works on GitHub pull requests from Slack, that habit covers only half of it.

Writing "I do the approving and merging" into the task is advised, because it states the requester's intent. The wording is still an instruction that Claude can lose track of, not a control. To prevent Claude Tag from merging, Ingrid should turn on GitHub branch protection rules that restrict who can merge. These rules apply to Claude too, so the branch protection rule enforces what the sentence merely asks for. Her team should keep the sentence in its prompts and add the rule to each repository where Claude must not merge.